Claude Code can carry a change from your working copy to a monitored pull request. It commits and pushes where that is possible, creates a GitHub, GitLab, Bitbucket, or Azure DevOps pull request when the branch lacks one, and reviews the change. Claude then keeps an eye on the pull request from that session, pushing fixes as reviewers comment or checks fail. The skill behind this is `/ship`, with optional `[level] [pr] [+bot]` arguments, and `/ship stop` ends the watching.